A developer building a recipe-planning app reads the first item of every Claude API response and shows it as the answer. After thinking is turned on, the screen sometimes comes up blank and sometimes works.

The cause is block order. When Claude thinks, thinking blocks come first in the response's `content`, ahead of `text` and `tool_use` blocks. Their number varies: a response can have none, one, or several in a row. Each holds either reasoning or a single progress update. With server tools, further thinking blocks can follow a tool result inside the same response.

The app should select blocks by type for display and avoid fixed positions:

```python
# content: the response's blocks as dicts
answer = "".join(b["text"] for b in content if b["type"] == "text")
```

This filter is for display only. The stored conversation keeps `content` whole.